**The `settings` object in Claude Tag API requests**

The `settings` object (`Settings` in the C# and Go SDKs) carries values such as `enabled` and `model` in Claude Tag API requests. Three operations use it:

| Operation | `settings` |
| --- | --- |
| Update Slack Channel | Required |
| Update Slack Workspace | Required |
| Set Up Slack Channel | Optional |

```json
{"settings": {"enabled": true}}
```

The Claude Tag API is in beta and open to Claude Enterprise organizations only.